**Where tool results and the session outcome appear in an Agent SDK run**

Tool results in a Claude Agent SDK run arrive inside user messages, and the outcome of the session arrives in the result message at the end. The other two kinds of message are the system init message and the assistant messages. All of them are emitted as Claude makes progress, so an application can handle each one when it arrives. The call that produces this stream is `query()`, available in both the TypeScript SDK and the Python SDK.